**Signature rules for overriding Zoom Windows SDK methods**

The Zoom plugin's build-errors guide for the Windows Meeting SDK, part of Anthropic's knowledge-work-plugins repository, sets out what must agree when an app overrides a method of an SDK interface. Parameter types have to match the base class exactly, and so do `const` qualifiers. Parameter names are free to differ. The guide offers this check for error C3668, which the compiler raises when a method marked `override` does not override any base class method.